**What's actually bundled in the Music Generator plugin on the Claude marketplace?**

Two components. The first is called Music Generator Megascenes, and it connects to megascenes.com. The second is named midi-arrangement-megascenes, and it is meant for cases where a person wants an instrumental arrangement of MIDI notes they have supplied. These two pieces make up the Music Generator plugin, which the Claude marketplace lists as a chord arranger: it takes explicit MIDI notes, produces an instrumental audio file with the chosen instrument, and saves that file in the user's MegaScenes library.